**I heard Mutiny's users liked the speed but thought the design fell short of human designers. Did the surveys say that?**

Only the first half matches. In Mutiny's early customer surveys, reported in Anthropic's case study, users said the product was 4.5x faster for creating sales assets than their previous workflows. On design, every respondent rated Mutiny's quality as meeting or exceeding the bar set by their own designers. Nine out of 10 sales reps also said Mutiny gave them an edge in competitive deals. All three results are what respondents said about Mutiny's Claude-powered product in those early surveys.